# How to remove your organization from Claude Code's managed settings

An admin who manages Claude Code in the terminal from the Enterprise Admin Console can keep managed settings on developers' computers beside the console's settings. These four steps undo that arrangement.

**1. Take out the organization ID.** Open the managed settings and find your organization's ID in `forceLoginOrgUUID` or `allowedAdminConsoleOrgUUIDs`. Delete the ID. When no other ID is in the setting, delete the setting itself.

**2. Take out `enforceAnthropicSignIn`.** This step applies only if you set it.

**3. Decide what to do with `parentSettingsBehavior`.** The answer differs by machine, so ask two questions about each computer, SSH host, and WSL distribution:

- Does any other managed setting remain there?
- Does Claude Desktop run sessions there on your provider?

If both answers are yes, don't change `parentSettingsBehavior`. Claude Desktop passes a policy to the sessions that it runs, and that policy includes the sandbox for Code sessions. Without the value `"merge"`, Claude Code by default ignores that policy. On every other machine, remove `parentSettingsBehavior` if you set it for the console.

**4. Have developers sign out.** Ask each developer to run this command in their terminal:

```
claude auth logout
```

The command clears the leftover sign-in to your organization. Tell developers beforehand that it reaches further than that one sign-in, because it removes their other Claude Code logins as well.